HIPAA eligibility does not extend to Claude Managed Agents (beta). The "Not eligible" status applies to all Managed Agents sub-features, and multiagent orchestration is one of them. Multiagent orchestration is the feature through which a session's agent delegates to subagents, starts workflow runs that use many agents, or consults an advisor model. The applicable endpoints are `/v1/agents`, `/v1/sessions` and `/v1/environments`.